**I'm new to this. Our gateway expects the key in an `x-api-key` header. Where do I put the key in Claude Desktop, and how do I get it sent that way?**

Two keys in Claude Desktop on third-party (3P) handle this. `inferenceGatewayApiKey`, a string available since 1.2581.0, holds the API key for the configured inference gateway. `inferenceGatewayAuthScheme`, available since 1.3036.0, controls how the gateway credential travels on the wire. Its default, `bearer`, sends an `Authorization: Bearer` header, and `x-api-key` sends an `x-api-key` header.

For your gateway, set the scheme explicitly:

```json
{
  "inferenceGatewayApiKey": "<your gateway key>",
  "inferenceGatewayAuthScheme": "x-api-key"
}
```

A gateway that expects a bearer token works with the scheme left at its default.